**Wrong workspace, no error**

*I've always assumed Claude Platform rejects a Messages API call if I send it from a workspace that doesn't have Enterprise Frontier Safeguards. That's my safety net, right?*

Don't rely on it. The workspace a Messages API request travels through is whichever workspace its credential acts on, and a request through the wrong workspace can succeed without Enterprise Frontier Safeguards (EFS). You have to select the workspace deliberately, and how you do that depends on the credential: a CLI profile for CLI sign-in, `workspace_id` for a federation token whose rule covers several workspaces, the `anthropic-workspace-id` header for a multi-workspace credential, or the key's scope for a single-workspace Developer API key.